No Anthropic API key is sent in the curl request that lists a workspace's rate limits on Google Cloud (Anthropic managed). The `Authorization: Bearer` header is still there, but its value is a Google Cloud access token inserted through shell command substitution when the request runs. For the List Workspace Rate Limits call to `claude.googleapis.com`, the header is `-H "Authorization: Bearer $(gcloud auth application-default print-access-token)"`, with the token coming from the `gcloud` command inside the parentheses.